`accept` is the answer to send when the person needs a new link for an `agent.mcp_elicitation` in Claude Managed Agents on Amazon Bedrock (beta). An elicitation is an MCP server's request that a person act, for example by signing in at a link, and clients answer it with a `user.mcp_elicitation_response` event. Sending `accept` does not guarantee a replacement: a new link comes only if the MCP server asks again.